When a topic in the Model Context Protocol (MCP) community calls for discussion, shared knowledge, problem identification and requirements gathering, one of the project's two group types is built for that work. It produces problem statements, use cases and recommendations, whereas Working Groups produce proposals, reference implementations and code. Active contribution is still expected. This group type is the Interest Group (IG), as described by SEP-2149, the Specification Enhancement Proposal created 2025-01-15 and kept at Final status as a record of the accepted design.